How many tokens did a streamed Claude API reply consume? Among the stream's events, the one to read for that is `message_delta`, because it contains the usage information along with other message-level updates such as `stop_reason`. An application that logs token counts per request should handle that event type in its stream loop. In the Anthropic TypeScript SDK, the completed message exposes usage as well:

```typescript
const finalMessage = await stream.finalMessage();
console.log(`Tokens used: ${finalMessage.usage.output_tokens}`);
```

Here `stream` is the object returned by `client.messages.stream()`.